The lead developer of a homework-feedback platform has one sprint to move from Claude Models on Google Cloud (Anthropic managed) to Claude Models on Google Cloud (Google managed) and wants an ordered checklist. The move takes five steps:

1. Set up access. The project must be able to use Agent Platform, and the calling identity needs credentials and a role with `aiplatform.endpoints.predict`.
2. Install the SDK package providing the Vertex client, in Python `pip install -U "anthropic[vertex]"`.
3. Replace the import and client. In Python, `AnthropicVertex` takes the place of `AnthropicGoogleCloud`.
4. Check model IDs and features. Models earlier than Claude 4.6 use `@` before the snapshot date, and features such as the Files API aren't supported.
5. Run a test request, then the platform's own code.

Before student traffic moves over, the lead reviews the rate limits, which Google Cloud manages for this offering.